Two credentials can reach one MCP server from self-hosted Claude Managed Agents. The vault credential occupies the `Authorization` header, the same place it goes when the entry has no identity field. The signed token that names the agent goes separately, without `Bearer`, in an `Agent-Identity-Token` header. Since the `auth` field sends the token in place of a vault credential, this arrangement needs `auth` replaced with `agent_token_header`:

```yaml
mcp_servers:
  - type: url
    name: tickets
    url: https://mcp-gateway.example.com/tickets
    agent_token_header:
      audience: https://mcp-gateway.example.com
```